Before a tool in Unreal Editor is called from Claude Code, two discovery steps come first: the available toolsets are listed, and then their schemas are described. The call itself is the third step, made with validated arguments. This three-step sequence is termed discover-and-dispatch, and it is how the Unreal Engine Skills plugin, listed in the claude.com marketplace, reaches the editor's tools.